# Design note: governing Claude Code hooks across an organization

Hooks are handlers, such as shell commands or HTTP endpoints, that Claude Code runs automatically at lifecycle events. This note covers what an administrator can control and what developers can add.

**What developers can define.** A developer has three settings files. `~/.claude/settings.json` applies to every project of theirs and stays local to their machine. `.claude/settings.json` applies to one project and can be committed so teammates share it. `.claude/settings.local.json` also applies to one project but is not shared, and it is gitignored when Claude Code saves a setting to it.

**How those interact with managed hooks.** Hook entries merge across levels, so developer hooks add to managed ones and never remove them. To block user, project, and local hooks, turn on `allowManagedHooksOnly` in managed settings.

**Limiting HTTP hooks.** Two allowlists apply:

* With `allowedHttpHookUrls` defined, an HTTP handler runs only when its URL matches the merged allowlist.
* With `httpHookAllowedEnvVars` defined, only the listed environment variables are interpolated into hook headers.

To cover hooks the organization deploys, these lists belong in managed settings. For other hooks, any settings file works.

**Where hooks reach.** Hooks from settings files, managed policy settings, and plugins also run on a subagent's tool events, including `PreToolUse` and `PostToolUse`. A handler tells which subagent made the call from the `agent_id` and `agent_type` input fields. Cloud sessions run hooks too, but they don't read a developer's local `~/.claude/settings.json`, so a hook kept only there won't be picked up from that file in the cloud.